A freelance journalist is preparing a piece on food charities and keeps a spreadsheet with columns for purpose, programs, region served, and website. Filling each row by hand takes most of an afternoon.

The Benevity connector for Claude returns those details. Its nonprofit profiles include mission statements, program descriptions, and geographic focus, and it also supplies direct website links to the organizations. With the connector enabled on a paid Claude plan, the journalist can ask Claude about each charity and get what the group sets out to do, which programs it runs, where it works, and a link to its site for follow-up reading.